During cleanup of a bike-share rebalancing service, two Go developers disagree about these lines, which ask Claude to reason before it suggests truck routes:

```go
adaptive := anthropic.ThinkingConfigAdaptiveParam{}
params.Thinking = anthropic.ThinkingConfigParamUnion{OfAdaptive: &adaptive}
```

One fears that deleting them will stop the reasoning. The service runs on Claude Sonnet 5.6, so either version works the same way. The lines request adaptive thinking, where Claude decides when and how much to think. On Claude Opus 5, Claude Opus 5.5, Claude Opus 5.6 and Claude Sonnet 5.6, sending this union from the Anthropic Go SDK is equivalent to omitting `Thinking`.

Two cautions apply. The equivalence does not reach Opus 4.7 or Opus 4.8, where an unset field meant no thinking. And `ThinkingConfigAdaptiveParam` is where `Display` is set, so code that opts in to thinking text still sends the union.